**Default or optional when attaching an MCP scope to the deployment's client?**

*Keycloak, self-hosted Claude Managed Agents. Also, which settings does the client scope itself need?*

Optional. For each scope that the MCP server defines, create a client scope with the scope's name and set it up as follows:

* **Settings:** turn on **Include in token scope**.
* **Mappers:** add an **Audience** mapper with the MCP server's URL in **Included Custom Audience**. A realm with an introspection client needs a second **Audience** mapper with that client in **Included Client Audience**.
* **Scope:** assign the scope's realm role, since a scope with no role goes to every agent.

Then add the client scope to the deployment's client as optional, and repeat for each new scope.